A student developer's build is broken, and he has been retelling the failure to Claude Code from memory: "something about a missing module, near the end." His summary leaves out most of what the log says.

Claude Code can take the artifact itself. He can paste errors, logs, screenshots, and plan output directly into the prompt, or type `@` to reference a file. Claude then reads the original material instead of his description of it. Since his build output is saved in a file named `build.log`, the question is short:

```text
why is the build failing? @build.log
```

Had the error only appeared in his terminal, he could copy the text and paste it into the prompt. A screenshot or the output of an infrastructure plan can go into the prompt directly as well.